Someone running Anthropic's computer-use-best-practices demo for the first time needs to verify the setup, try a task that is safe, and then look at what the model saw. A guided path through those steps, consisting of an environment check, a single browser-only task and the opening of the trajectory viewer, is provided by a skill named `first-run`. It lives in the claude-quickstarts repository on GitHub at `computer-use-best-practices/.claude/skills/first-run/SKILL.md`.